A business owner who wants to build a website, and then keep running it, from within Claude can find a plugin in the Claude marketplace that is presented for that purpose. It is called Business Websites by Sitelas. The claim that it lets a user both build and run a business website from Claude comes from the plugin's own marketplace listing.